A developer who wants to understand Claude API tool use before relying on an abstraction can write the agentic loop by hand first and swap it out later. The path runs from one tool and one call, through several tools, parallel calls and failure handling, to the SDK tool runner, which runs the loop automatically (Python beta method `client.beta.messages.tool_runner()`). Anthropic teaches this sequence with a calendar agent in the guide titled "Tutorial: Build a tool-using agent."